**Q: Is there anything for Claude Code that helps with adding Mercado Pago payments to an app?**

Yes. The Claude marketplace lists a plugin named Mercado Pago, which is a Mercado Pago integration toolkit for Claude Code. It is built around one agent that routes to four skills. The mp-integrate skill is a wizard for the integrations themselves, mp-webhooks supplies a webhook receiver scaffold and diagnostics, mp-test-setup deals with test users, credentials and test cards, and mp-review runs quality and security checks. The single agent is what routes among those four skills.